Mei leads a small engineering team at a medical billing firm. The firm's Claude Enterprise Primary Owner has already activated HIPAA compliance and accepted Anthropic's Business Associate Agreement (BAA). Mei wonders whether that also takes care of the coding sessions her developers run in their terminals and the desktop sessions the analysts run.

One more step is needed. For Claude Code (local mode) and Claude Cowork (local mode) to be covered under the BAA, the Primary Owner must also apply the HIPAA configuration, an organization setting, to both products. Local mode means a session that runs on a member's own computer: Claude Code in the terminal, Claude Code in the Code tab of Claude Desktop, or Cowork in Claude Desktop.

Mei should ask the Primary Owner to apply the configuration to both products. Activating HIPAA compliance and accepting the BAA do not cover these two tools by themselves.